While taking inventory ahead of a move from Claude Enterprise to Claude Desktop on a cloud provider, Hana notices that one team uses a Claude model nobody else can select. She has been messaging colleagues to work out why it's special and whether it exists on their cloud platform.

Two published references answer her faster. Some Claude models are restricted models, available only through limited access programs such as the Cyber Verification Program. The Covered Models page lists them, so Hana can compare her inventory against it to see which of her organization's models fall into this category. Each model's own page then lists the platforms it's available on, which tells her whether the chosen provider carries it. Any restricted model she finds belongs in the migration plan as a separate step with lead time.